Dmitri's research assistant connects to whatever MCP servers its users add. To find out which ones offer instruction packs, he considered firing a catalog request at each server and catching the failures.

Probing is unnecessary under SEP-2640, the MCP Skills Extension proposal created 2026-04-23. A server that offers skills (directories with a `SKILL.md`) declares the extension, identified as `io.modelcontextprotocol/skills`. Every server that declares it implements both `skills/list`, which enumerates its skills, and `skills/get`, which returns one skill's entry by URI.

His client should look for the declaration and issue those two calls only after seeing it. Once it is present, both methods are available, though the listing itself may be empty or partial. A client that predates the extension never issues either call. The third method, `resources/directory/read`, is optional and depends additionally on the `directoryRead` capability setting.